**Isn't memory just for chatbots that remember your name?**

*I've been ignoring Claude's memory tool because we build internal agents, and I assumed it only handled personal touches in chat.*

Agents are a core audience for it. The Claude API memory tool, a directory of files that persists between sessions, suits three kinds of need.

The first is project context: an agent working over multiple sessions keeps track of where the project stands. The second is learning from history: lessons from past interactions, decisions, and feedback get applied to new tasks. The third is a knowledge base that grows over time, held in files so that it doesn't all have to sit in the context window.

If an internal agent of yours matches any of these, the tool fits. Your application provides the storage.